For work on `.swift` files, Claude can get instant error detection along with type info, find-references and go-to-definition from a skill built on SourceKit-LSP. The phrase "swift lsp" is one of the triggers listed for it. This skill is named `swift-lsp`, and it is the only item that the Swift LSP plugin in the Claude marketplace includes.